Three weeks passed between the day a solar-installer quoting tool got its Amazon S3 bucket through Anthropic's checks and the day someone tried to connect it to a Claude workspace. In between, a colleague tidying up AWS resources pointed the bucket's default encryption at a different key. The connection attempt was turned down, even though the earlier checks had passed.

With customer-owned storage for Enterprise Frontier Safeguards (beta), passing activation doesn't settle the matter. Anthropic checks an Amazon S3 bucket again at attach time. If the default encryption key changed after activation and no workspace uses the bucket yet, Anthropic refuses the attach.

What comes next depends on how the IAM roles were built. Roles created with the team's own tooling can be moved to another key by deleting the External Storage, updating permissions and registering again. Anthropic's CloudFormation template and Terraform file support only one key.